Wen's shipping-quote agent starts with a rate lookup that reads a stored price table. When the live carrier feed comes online mid-conversation, she wants a live version of the lookup, under the same tool name, to take over.

In the Anthropic Ruby SDK's beta tool runner, created with `betas: ["inline-tools-2026-09-15"]`, `#add_tools` does this. It takes one or more of what `tools:` holds and sends the whole definition. An added `Anthropic::BaseTool` can be called from the request that carries its definition, and it replaces a tool of the same name straight away.

```ruby
runner.each_message do |message|
  runner.add_tools(live_rates) if feed.just_connected?
end
```

Here `live_rates` is Wen's `Anthropic::BaseTool` instance with the same name as the old lookup, and `feed` is her own object. The timing matters: a call the model has already made in the message being handled runs the new tool, not the old one.